Telemetry in Claude Desktop could be both exported and blocked with the baseline MDM keys listed under v1.3036.0, dated 2026-04-16. Pointing the app at an OpenTelemetry collector involves a string endpoint in `otlpEndpoint`, an enum exporter protocol in `otlpProtocol` and an object of exporter headers in `otlpHeaders`. Blocking uses a separate boolean per category: essential telemetry has `disableEssentialTelemetry`, nonessential telemetry has `disableNonessentialTelemetry`, and nonessential services have `disableNonessentialServices`.